`ExternalKeyID` (C# and Go), `externalKeyId` (Java) and `externalKeyID` (PHP) all map to `external_key_id` in the Claude Platform Admin API's create-workspace request. The field attaches a customer's registered encryption key to the Enterprise Frontier Safeguards (EFS) workspace linked to them. Set it only when you registered a key for that customer, since the key is an optional part of the setup. The attachment is permanent, and Anthropic's record of the key can't be deleted, even after you archive the workspace and delete the user profile.